**Why the model reads an error after a large MCP call**

On a self-hosted Claude Managed Agents server, an agent can call a tool on an MCP server and have an error reach the model where the tool's output should have been. When the output was very large, size explains it: the server refuses anything above 8 MiB. That figure is the limit for MCP tool results.